Exporting the content of a Claude Code session is something a checked-out repository shouldn't control. For that reason, from v2.1.251 on, the variables that do it are discarded when they appear under `env` in a project or local settings file, and they need to come from your shell, `~/.claude/settings.json`, or managed settings. Three variables make up this group: the detailed beta tracing pair `ENABLE_BETA_TRACING_DETAILED` and `BETA_TRACING_ENDPOINT`, along with `OTEL_LOG_RAW_API_BODIES`.